Finding a connector in the Claude Console and asking Anthropic to review it for the **Continue with Claude** dialog box (beta) takes a single Claude account that has authority in two organizations. In the Console organization, it holds the Admin role. In the claude.ai organization that owns the listing, it holds a role that manages the listing. The claude.ai role named Admin doesn't qualify, and custom roles are uncertain, so on Team and Enterprise plans choose someone who is an Owner or Primary owner.